Metadata that keeps appearing in session lists does not prove that transcript content is readable. An organization may see its local sessions (Cowork, Claude Code, and others on users' machines) listed by the Compliance API while the messages endpoint answers 503 Service Unavailable. That combination occurs while the organization's customer-managed encryption key cannot be used; with the key usable, transcripts arrive in the normal way.